Three features of a fitness-coaching app call three different Claude models, and the meal planner is the one on Claude Opus 4.8. The engineer in charge keeps a calendar of guessed end dates, refreshed whenever somebody mentions a rumour in team chat.

Claude Platform has a "Model deprecations" page that replaces the guesswork. It reports lifecycle status and retirement commitments for every Claude model, so the same page serves all three features:

```
https://platform.claude.com/docs/en/about-claude/model-deprecations
```

For the meal planner, Claude Opus 4.8 has the status Active (legacy): it is still available, and developers should consider migrating to Claude Opus 5.6. Its retirement will come not sooner than May 28, 2027. The engineer can look up the other two models on that page and fill the calendar with published commitments.